**Guided or manual setup for a Claude Code self-hosted environment**

*Q: When would I bother with the manual steps if one command can walk me through it?*

Two situations call for the manual steps when you set up a Claude Code self-hosted environment (public beta, Team and Enterprise plans).

The first is a host where an interactive session isn't possible. The guided setup, `claude self-hosted-runner setup`, works by starting an interactive Claude Code session.

The second is when someone with the Owner role created the environment and handed you its secret. The guided setup needs an Owner sign-in, so in that case you follow the manual steps and start the runner, the process that executes sessions, from a terminal on the host.